**When a marketplace URL is cloned and when it is a direct link**

A web address given to Claude Code as a marketplace location is treated as a git repository if it has the `.git` suffix, includes `/_git/`, or points to a repository on github.com or gitlab.com. The `user@host:path` form counts as git too, and a trailing `#ref` fixes the ref. Those inputs become `git` marketplace sources. Any other `http://` or `https://` address is taken as a direct link to `marketplace.json`, a `url` source. The command that applies this sorting is `claude plugin marketplace add`.

```bash
claude plugin marketplace add git@git.example.com:team/plugins.git
claude plugin marketplace add https://gitlab.com/team/plugins
```